**Live chat is attributable on Bedrock; the nightly batch is not**

Consider a product that streams Claude replies to customers by day and runs a batch inference job overnight, all on Amazon Bedrock. The streamed calls can identify the customer through `Converse`, `InvokeModel` or the Messages API on `bedrock-runtime` (Claude on Amazon Bedrock). Calls to `bedrock-mantle` (Claude in Amazon Bedrock) can be attributed too. The batch job should go out with no ID, so it isn't tied to an end customer. The identifier involved is the user profile ID.